Partway through a fact-checking session, Amara, a newsroom developer, wants Claude to gain web search. She also tried adding a plain hash describing a client-side archive lookup, and calls to it came back "not found".

Both cases involve raw definitions passed to `#add_tools` in the Anthropic Ruby SDK's beta tool runner, which needs `betas: ["inline-tools-2026-09-15"]`. A raw definition is sent as given and is never run by the tool runner. That covers server tools:

```ruby
runner.add_tools({type: "web_search_20250305", name: "web_search"})
```

It also covers client tools with nothing to run behind them, and a call to one of those gets the "not found" error result, which is what Amara saw. For the runner to execute her lookup, she should add it as an `Anthropic::BaseTool`. A raw definition has one more effect: it stops a tool of the same name from running.